**Shortening slow setup in a Claude Code cloud environment**

Installs that don't depend on each other can run at the same time in a Claude Code cloud environment's setup script: end each with `&`, then call `wait`. One download too large to finish in time belongs elsewhere, in a SessionStart hook that starts it in the background. The goal is a total runtime below roughly five minutes, because slower setup prevents the environment cache from being built for later sessions.